The founder of a small consultancy repeats the same steps for each new prospect: decide whether it is a fit, label it, update the record, write the first message. Shahboz Ibragimov, a business development representative on Anthropic's Japan team, assigned that sequence to Sabaki ("handling"), one agent in the fleet on Claude Managed Agents that he calls the Nakama.

According to his October 2026 article, Sabaki triages the leads assigned to him. It qualifies each lead, categorizes it against pre-set criteria, and takes the next step defined for that category, such as drafting a reply that points the lead to self-serve or crafting a customized first email. It also updates the lead record in Salesforce and drafts the first-touch email. The draft's contents come from the Nakama's shared knowledge base, a memory store that every agent in the fleet reads and writes.